**How to trial fast mode for Claude Opus 5.6 on Google Cloud, starting from Claude Opus 5.5**

Fast mode gives faster output at premium pricing. It launched for Claude Opus 5.6 on December 21, 2026, on Claude Models on Google Cloud in both the Anthropic managed and the Google managed offerings. Anthropic released the model (`claude-opus-5-6`) that day for long-running agentic coding and knowledge work, at $4 USD per MTok (million tokens) of input and $20 USD per MTok of output.

1. **Confirm data retention first.** Claude Opus 5.6 requires 30-day data retention unless your organization is eligible to use it with zero data retention (ZDR). At launch, Anthropic asked organizations on a cloud platform, along with those that use ZDR, to check that they meet this requirement.

2. **Finish the model migration.** Work through the Claude Opus 5.6 migration checklist before you switch. Code written for Claude Opus 5.5 can break if it edits a conversation's system prompt, tools, or earlier messages.

3. **Add a progress indicator if you show thinking summaries live.** Claude Opus 5.6 delivers them after the reasoning ends.

4. **Look up the fast mode price for your offering.** On Claude Models on Google Cloud (Google managed), Google Cloud sets the prices. The Anthropic managed offering also bills fast mode at premium pricing.

5. **Set the parameter.** On the Google managed offering, it goes on a Messages API request:

```json
{ "speed": "fast" }
```

6. **Compare the runs.** Send the same tasks with and without `speed: "fast"`, and weigh the time saved against the premium.